Does the GitHub repository belong on the agent or on the session in Claude Managed Agents (beta)? It belongs on the session. The agent is created beforehand and is passed by its ID as `agent: $agent->id`. Alongside it, the PHP call carries `environmentID: $environment->id`, `asyncTools: ['type' => 'enabled']`, `vaultIDs: [$vault->id]` for the vault that holds the GitHub MCP credential, and a `github_repository` entry in `resources`. All of these arguments go to `$client->beta->sessions->create`.